**Leaving the stop signal to one component**

Two SDK helpers in self-hosted Claude Managed Agents (beta) can each post the stop signal for a work item. The work poller, which claims items from the queue, does so by default when your loop body ends. `EnvironmentWorker`'s single-item method, `handle_item()` in Python, `handleItem()` in TypeScript and `HandleItem()` in Go, does so as part of its own job. When your loop combines them, the method keeps the task and the poller gives it up. The poller setting to change is `auto_stop` (TypeScript: `autoStop`; Go: `AutoStop`), which you set to false.